**Q: Our onboarding runbook for Claude Platform says every end customer still has to go through Anthropic's verification link for EFS, even after we mark them. Is that step right?**

Not for customers you marked. When your platform marks a customer as eligible for Enterprise Frontier Safeguards (EFS), Anthropic accepts that mark in place of its own verification. On Claude Platform, you therefore don't create an EFS verification link for that customer, and you don't send one. The Claude Console might display a link to the Verification Portal (https://portal.anthropic.com) while you add or mark a user profile, and you don't need that link either. Update the runbook so marked customers skip the link step.